**Clearing versus keeping MCP tool policies (TypeScript Agent SDK)**

Leaving out `tools` and passing `tools: []` have opposite effects on a running in-process MCP server in the TypeScript Agent SDK (v0.3.301 or later for policy lists). Omission preserves whatever policies are active, while the empty array removes all of them from that server. Supplying one or more entries swaps them in for the existing policies instead of adding to them. These rules apply to configs passed to `setMcpServers()`, which must also be given the other in-process servers and previously added servers to keep them connected.

```typescript
// records is the createSdkMcpServer() result
const noPolicies = { ...records, tools: [] };
```